Developers at an online retailer keep asking their IT administrator, Lena, for the exact Amazon Bedrock IDs of the two deployments the company runs. She wants both to show up in Claude Code's `/model` picker under names the team recognizes, while the standard choices stay visible.

Lena can deploy the `modelPicker` setting, which lists models for the picker and requires Claude Code v2.1.242 or later, in `managed-settings.json`:

```json
{
  "modelPicker": {
    "options": [
      { "model": "us.anthropic.claude-opus-4-8", "label": "Opus (production)" },
      {
        "model": "us.anthropic.claude-sonnet-4-6",
        "label": "Sonnet (production)",
        "description": "Day-to-day work"
      }
    ]
  }
}
```

Because `replaceBuiltInOptions` is left unset, the two Bedrock rows are added after the built-in lineup. The Sonnet row carries its own second line, "Day-to-day work," while the Opus row gets a generic one written by Claude Code. The labels affect only the display, not the model that runs.